Could a hire abroad create a permanent establishment or taxable nexus while no entity yet exists? How long is the company exposed if it starts hiring with that question still open? What tax applies locally to RSUs (restricted stock units) and options, and should local tax counsel advise employees at grant and at vesting? If an entity is set up, which intercompany services agreement must link the subsidiary to the US parent? Legal puts these questions to tax counsel under Step 3 of the international-expansion skill in Anthropic's employment-legal plugin.